The Legal Builder Hub `customize` skill, in Anthropic's claude-for-legal repository, tells Claude to begin by reading two files: the plugin config and the shared company profile one level up.

```
~/.claude/plugins/config/claude-for-legal/legal-builder-hub/CLAUDE.md
~/.claude/plugins/config/claude-for-legal/company-profile.md
```

If the plugin config does not exist, or still contains `[PLACEHOLDER]` values, the skill has Claude tell the user to run `/legal-builder-hub:cold-start-interview` first. The stated reason is that customize is for adjusting a profile the user already has.